**We're changing the OAuth scopes that our app requests, so linked customers will go through approval again. Will that unlink them from Linked billing or set off a round of emails?**

Neither happens. When a customer who is already connected through Linked billing (the Claude API beta where the customer's Claude organization pays for your app's usage) approves your app again with other scopes, the existing connection ends and a new one replaces it. The customer stays linked as a result. Anthropic sends no email to the customer's Admin and Billing members for this replacement, neither an unlinking notice nor a fresh linking one. If you want the rest of the customer's team to hear about the scope change, your product has to tell them.